**`connectors_used_count` and related connector metrics**

`connectors_used_count` and `distinct_connectors_used_count` appear in List User Activity in the Claude Enterprise Analytics API. After the November 20, 2026 session change, in most chats they split as messages did: `chat` before the session started, `sessions` after. Each total across both objects could be higher or lower. In Get Connector Usage, `individual_auth_distinct_user_count` and `managed_auth_distinct_user_count` could leave out some users of chats the change reached, and so be lower. Other counts from the connector, skill, and plugin usage endpoints could move in either direction.